**`run_turn()`: intended scope**

`run_turn()` is the entry point of the Python reference client for Claude Managed Agents async tools: it sends one user message and reads events until the turn is over. It is meant for one turn at a time, and only on a session that the same process created. It has a known gap. After a reconnect, it can start a call whose subagent thread has already terminated, unless the client also tracks `session.thread_status_terminated` and drops those calls.

```python
run_turn("Deploy main to staging.")  # one turn at a time, on a session this process created
```